The org-level agent is the one agent that every organization has in @Claude's configuration model, where an agent is the unit of identity that owns sessions and carries settings. There is exactly one per organization. According to the `config-guide` skill of Anthropic's claude-tag-troubleshoot plugin, a bare `@Claude` mention resolves to the org-level agent when no narrower agent scope (an overlay bound to a Slack workspace or channel) matches.